The `generate-account-plan` command in the partner-built Common Room plugin (anthropics/knowledge-work-plugins) gives Claude a process with five numbered steps. Step 1 is full account research. Step 2 is stakeholder mapping, step 3 is engagement analysis, and step 4 is web search, which the command marks as supplementary. Step 5 is synthesis, in which Claude combines all the gathered data into a structured account plan.